An engineering director wants his company's shared skills and plugins to stay available to the sales team in Claude, but he doesn't want them showing up in developers' terminal coding sessions. His first idea is to flip an organization-wide switch, and neither obvious switch does the job. On a Claude Team or Enterprise plan, turning off Skills for the organization does stop skills and plugins from syncing to Claude Code and removes the ones already synced there, but it turns off Skills itself, which plugin marketplaces require. Turning off Cowork has no effect on the sync to Claude Code. The fitting control is in Claude Code managed settings: set both `syncClaudeAiSkills` and `syncClaudeAiPlugins` to `false`. That stops only the sync, and the skills and plugins remain in Claude.